A developer building a procurement report for a logistics firm has to show how much the company's discount saved on Claude last month. He assumed he would need to rebuild undiscounted prices by hand.

Both numbers arrive in each row of `GET /v1/organizations/analytics/cost`, the cost endpoint of the Usage and Cost Analytics API (beta). Every row has a `cost` object with four fields:

- `amount` is the cost after discounts and before any credits are applied.
- `list_amount` is the cost at list prices.
- `currency` is always `"USD"`.
- `requests` is the request count.

```json
"cost": {
  "currency": "USD",
  "amount": "41280.000000",
  "list_amount": "51600.000000",
  "requests": null
}
```

Comparing `list_amount` with `amount` shows the discount. Credits are not reflected in `amount`, so the report should label it as a pre-credit figure. The sample has `requests: null` because it comes from a query grouped by `cost_type` and `token_type`.